**How to fill in the Brand Voice guideline template when there are no transcripts**

Tribe AI's Brand Voice plugin for Claude Cowork generates brand voice guidelines from documents and from conversations such as sales calls and meetings. Its output template, part of the guideline-generation skill in Anthropic's knowledge-work-plugins repository, explains what changes when only documents are on hand.

1. **Note the limitation in the metadata.** The "Generation Metadata" block at the top lists items such as documents processed and conversations analyzed. When only documents are available, say so there.

2. **Remove two sections.** Without transcript data, the template directs you to omit "Language That Works" and "Language to Avoid". The second of these normally lists anti-patterns, each naming a phrase or pattern, the problem it causes and a better alternative:

```markdown
### Anti-Patterns
1. **"[Phrase/pattern]"** — Problem: [what happens], Better: "[alternative]"
```

3. **Apply the general omission rule elsewhere.** Any part of the guidelines that has no data behind it should be left out entirely. The usage notes put it this way: "Omit sections with no data rather than including empty placeholders".

4. **Write down what is missing.** "Data Gaps & Recommendations" is a checklist of missing material, and each gap is paired with a specific recommendation for filling it:

```markdown
- [ ] [Gap 1]: [recommendation to fill it]
- [ ] [Gap 2]: [recommendation to fill it]
```

The finished guidelines are shorter than a version built with transcripts, and the metadata tells readers that they rest on documents alone.